The office manager of a moving company has access to Google data that Claude needs, but Claude's calls arrive under a machine identity instead of hers. The developer wants to know how to switch.

That is the default for a `gcp_service_account_key` credential in a Claude Tag Bundle: with no `subject`, Claude acts as the service account. Setting the optional `subject` to a Google Workspace user's email address makes Claude act as that user. There is a precondition on Google's side. The service account needs domain-wide delegation, which a Google Workspace administrator grants, so the developer should ask the administrator first.

```python
from pathlib import Path

auth = {
    "type": "gcp_service_account_key",
    "key": Path("service-account-key.json").read_text(),
    "scope": "https://www.googleapis.com/auth/devstorage.read_only",
    "subject": "office.manager@example.com",
}
```

The Python snippet shows the `auth` object. The Claude Tag API is in beta and available only to Claude Enterprise organizations.